`permissions.blockReadsOutsideWorkingDirectories` is a Claude Code setting that requires v2.1.257 or later. While it is on, recognized file-reading Bash commands such as `cat` prompt for reads outside the working directories, even in `bypassPermissions` mode. An unsandboxed retry can prompt too. For a path that the `permissions.blockReadsExemptPaths` key exempts, some file-reading commands, `cat` among them, follow your permission rules and permission mode instead.